**There's a bug in our handler that returns 500 for one rare event type, while everything else gets a 204. A teammate says we're burning through a failure quota and Managed Agents will cut off the webhook endpoint. True?**

No such quota exists. This kind of auto-disable depends on duration, not on a count of deliveries: the endpoint must fail continuously for a sustained period, and then `disabled_reason` becomes `auto-disabled after sustained delivery failures`. A single `2xx` resets the window, so your successful 204 responses keep resetting it, and one flaky event can't disable the endpoint. The bug still costs you data, because each failing event is dropped silently after up to three attempts. Note that a `3xx` response or a non-public IP disables an endpoint immediately.